**Q: Our MCP server has no auth at all, yet Claude for Excel shows a "Connect" button for it. It's defined in `mcp_servers`. How do I get rid of that?**

The button means the Claude for M365 add-in is offering a sign-in that your server can't complete. For a server listed in `mcp_servers`, in a deployment through Amazon Bedrock, Google Cloud Vertex AI, Microsoft Foundry or an LLM gateway, set this on the server's entry:

```json
"discover": false
```

Don't judge the result from a pane that was already open. An add-in that is running when you change the setting can keep showing "Connect" until it reloads. This fix is for `mcp_servers` entries; a server from the Enterprise Admin Console uses its "Headers" and "OAuth" settings instead.